A contract-drafting tool keeps very long conversations with Claude, and its developer wonders whether rewriting the system prompt to add one instruction really matters to the bill.

Anthropic measured this on the Messages API with Claude Fable 5.1, Claude Opus 5.5, and Claude Sonnet 5.5. The test used a cached conversation of about 100,000 tokens that included the model's first reply with its thinking.

| Change | Cost |
| --- | --- |
| System prompt edit | up to $1.26 USD |
| Top-level effort change | up to $1.02 USD |
| Either change in a message | up to $0.026 USD |

The system prompt edit ran about 25 to 50 times the cost of identical text sent as a mid-conversation system message. The top-level effort change ran 20 to 40 times the in-message version. Where the model supports them, the tool should use mid-conversation system messages and per-message effort (beta), which keep the prompt cache.